**Q: Where do I look up retention controls for Claude on Bedrock or the Google-managed offering? Anthropic's ZDR terms?**

Go to the cloud provider's policies. For Amazon Bedrock and for Claude Models on Google Cloud (Google managed), the party acting as data processor is the cloud provider and not Anthropic. The counterparts to Anthropic's zero data retention (ZDR) and HIPAA readiness arrangements are therefore set out in each platform's own data retention and compliance policies.

Watch the product names, because two similar-sounding offerings work differently. On Claude Platform on AWS and Claude Models on Google Cloud (Anthropic managed), Anthropic is the processor, and the retention policy is the same as for the first-party Claude API.